**Test connection** in Inference hooks (Claude Enterprise only) sends your AI security server a synthetic test prompt, and Anthropic reuses that prompt to probe for recovery after the circuit breaker has tripped and stopped enforcement. You can recognize it by `source.application`, which is `config-test`. It carries a signature like any other request and contains no user content. Give it a normal verdict, including on a server that otherwise handles only files. The prompt sent from **Test connection** is not counted toward the circuit breaker.